`x-api-key` authenticates the control-plane calls that monitor and control the work queue of a Claude Managed Agents self-hosted environment, namely `stats` and `stop` under `client.beta.environments.work.*`. The environment key, which workers use, is not the credential for these calls. They also use the `managed-agents-2026-04-01` beta header. Make them from a machine other than the worker host: setting `ANTHROPIC_API_KEY` on that host exposes an organization-scoped credential to the agent's tool calls.